Matching an Access Transparency event to its owner can be done by tagged ID or by UUID. On an `anthropic_access` activity in the Compliance API Activity Feed, the `org_...` value is `organization_id` and the UUID is `organization_uuid`. For the workspace, a string or null appears in `workspace_id`, and a second field can give a UUID. That second field falls outside any inclusion proof from the transparency log (beta), the organization's signed event record, since it isn't among the log's leaf fields. Its name is `workspace_uuid`.